An office-management bot has a growing table of canned apologies, one per backend failure, and it still says something unhelpful whenever a new failure appears. Its developer wants the assistant to work out a sensible next step from the actual message.

With tool use on the Claude API, return the failure as a `tool_result` block marked `is_error: true`. Claude gets both the flag and the error text, and it has three ways forward: call the tool again with corrected input, ask the user to clarify, or explain the limitation.

Take a request to `claude-opus-5-6` for an all-hands meeting with 15 invitees, where the calendar tool fails with "Too many attendees (max 10)". An expected reply tells the user that each event allows only 10 attendees, then offers to split the meeting into two sessions or asks which 10 people should take priority.